Get Workspace Member is an endpoint of the Claude API that belongs to the organization group of endpoints, under the `/v1/organizations/` path. It retrieves the membership record of one user in one Workspace. The caller names both the Workspace and the user by ID, and the endpoint answers with a single `WorkspaceMember` object that describes that pairing. Each request concerns exactly one user and one Workspace.

```
GET /v1/organizations/workspaces/{workspace_id}/members/{user_id}
```